A help desk developer is adding a Zoom lookup to a support tool and needs the call that returns the code identifying a participant. In the Zoom Conference Room Connector (CRC) API there is one such call, the only operation under the Participant tag, as recorded in the Zoom plugin's `crc.md` reference in Anthropic's knowledge-work-plugins repository:

```
GET /crc/participant_identifier_code
```

Its summary is "Get participant identifier code" and its operation ID is `get_participant_identifier_code`. The path template contains no ID placeholder, and it is appended to the base URL `https://api.zoom.us/v2`. No create, update or delete operation appears under this tag. Scope names in this API are defined per operation, so the reference advises checking the Zoom API Hub operation page for the exact scopes before she implements the call.